**`stop_reason.event_ids` and the two common idle reasons**

`stop_reason.event_ids` is an array that names every call waiting on you at the moment a thread goes idle with `requires_action`. In Claude Managed Agents with async tools (beta), that stop reason needs two conditions together: a call waits on you, and nothing else can continue without an answer. The stop reason `end_turn` appears in other circumstances, either when the agent waits with no script open and nothing left to read, or when you interrupt it.